A user profile in a promptable offering maps to one end customer. When a business offers Enterprise Frontier Safeguards (EFS) through an offering classified as promptable, it uses a single user profile for each of its own customers. The count rises to two in one case: an end customer that itself serves Claude to its own customers. A promptable offering's traffic must never go under a shared user profile.